A batch submitted through Claude Models on Google Cloud (Anthropic managed) belongs to a particular workspace, and so does a file, a skill or a Claude Managed Agents session. Other workspace resources follow the same rule. Say an organization has the Default Workspace plus a second workspace made for experiments. A batch sent with the experiments workspace set for the request belongs to experiments, not to the Default Workspace. What selects the owner is the workspace ID, a value that each workspace has separately and that you set for the request.